A product manager at a scheduling startup is about to propose a third rewrite of the same feature and expects her colleagues to ask whether the first two attempts were wasted. Kareem of Clay described repeated rebuilding as Clay's normal method in "The Claude Code guide for startups," published August 20, 2026. "What we do at Clay is you build it and then you build it again and then you build it again," he said. By his account, the fourth build is when the team knows everything that's needed and gets it right. He also separated rebuilding from discarding: "And so we don't necessarily throw away things. We just rebuild it: and this time with more clarity." The guide places his remarks under its fourth rule, "Build for rebuilding."